**Q: My understanding is that Anthropic's Claude Tag analytics agent can query a table containing personal data without being able to read those columns. Correct?**

Correct, per Anthropic's data team in August 2026. Governed data isn't automatically safe from PII (personally identifiable information), since a curated table can still carry an email address. The team therefore classifies PII at the column level, using a data catalog with column-level lineage. When new columns land, Claude scans them and flags likely PII candidates for human review. A human applies the classification in the column's metadata, and lineage propagates the label to derived tables. Claude Tag's service account holds no PII clearance, so the warehouse's column-level access controls let it query the table while the sensitive columns stay unreadable.